**Q: The Claude API returns citations as structured data, but I want footnote numbers like a paper has. Is there an example in Python?**

Yes. The Claude Cookbook's Citations notebook has a Python helper, `visualize_citations(response)`, that converts citation data into numbered references. It walks through `response.content`, processes only the blocks where `content.type == "text"`, and appends a marker such as ` [1]` to a block when its `citations` attribute exists and is non-empty. This simplified version keeps that loop:

```python
formatted_text = ""
citation_counter = 1
for content in response.content:
    if content.type == "text":
        text = content.text
        if hasattr(content, "citations") and content.citations:
            for citation in content.citations:
                text += f" [{citation_counter}]"
                citation_counter += 1
        formatted_text += text
```

The full helper also sorts the citations, reuses numbers for repeated passages and adds a reference list. Your request needs `"citations": {"enabled": True}` on each document you want cited.